**`dependencies` in `plugin.json` and mod nouns**

`dependencies` in a plugin's `plugin.json` is where a plugin outside the anthropics/claude-code repository lists a Claude Code mod whose noun it depends on. A mod is a plugin whose behaviour lives in a hooks module, and a noun is a member it adds to the `$` object, such as `$.telemetry`. For a mod listed there, the engine lays the mod's contract, the declaration file holding the noun's types, beside `claude-code/` in the plugin's `.claude-plugin/types`.